For a hotel group's housekeeping agent, a developer is building an admin form where each manager picks a saved notebook, decides whether the agent may change it and adds a short note. The form needs validation rules. It maps onto the `memory_store` session resource in Claude Managed Agents, which attaches a memory store (public beta), a persistent collection of text documents, when a session is created. The resource has four fields:

- `type` is required and is `"memory_store"`.
- `memory_store_id` is required and has the form `memstore_...`.
- `access` is optional: `"read_write"` by default, or `"read_only"`.
- `instructions` is optional and holds at most 4,096 characters.

An entry as a Python dict:

```python
{
    "type": "memory_store",
    "memory_store_id": store.id,
    "access": "read_only",
    "instructions": "Room-turnover checklists for this hotel.",
}
```

Omitting `access` leaves the store writable.